Plan usage is a cost to weigh before handing Claude a stream of related tasks to run as parallel threads. Compared with working in one session, that setup draws down your plan more quickly. The feature carrying this tradeoff is Claude Code Projects, offered as a public beta to Pro, Max, Ultra, Team, and Enterprise plans.